Three Claude Managed Agents sessions have all gone quiet. The first is ready for its next `user.message`, the second cannot proceed without a `user.tool_confirmation` or `user.custom_tool_result`, and the third was paused on reaching its session budget cap. All three report the status `idle`. A client that assumes a single meaning for that status will misread two of them. The detail that separates the cases is the `stop_reason` attached to the idle state.